**The Claude API memory tool and just-in-time retrieval**

The memory tool in the Claude API lets Claude create, read, update and delete files in a memory directory that persists between sessions. It is the key primitive for just-in-time context retrieval, a pattern in which an agent does not load all relevant information upfront. The agent stores what it learns in memory and pulls it back on demand. As a result, the active context stays focused on what is currently relevant, which is critical in long-running workflows where loading everything at once would overwhelm the context window.